In a test suite for a dog-training advice app, one check should reject any model ID that cannot run the nightly job in which Claude merges the agent's duplicate notes. The team uses Sonnet and Haiku models, so the developer needs an allowlist for those two families.

The nightly job is a dream, the Claude Managed Agents feature (research preview on the Claude API) that reads a memory store plus past session transcripts and outputs a reorganized store. Four Sonnet versions are supported: Claude Sonnet 5.6, 5.5, 5 and 4.6. Claude Haiku 5.5 is the only supported Haiku model. In Python, the list reads:

```python
allowed = {
    "claude-sonnet-5-6",
    "claude-sonnet-5-5",
    "claude-sonnet-5",
    "claude-sonnet-4-6",
    "claude-haiku-5-5",
}
```

Several Opus and Fable models also run dreams, should the team add those families later.